**Dialogue: two engineers tune prompts for Claude Opus 5 and Claude Fable 5.1**

**Priya:** The support bot on Claude Opus 5 writes answers far longer than we want. I turned the effort setting down and the length is still a problem.

**Tomas:** Lowering effort doesn't reliably shorten user-facing responses on Claude Opus 5, and its defaults can run long. Put the request in the prompt: say explicitly that answers should be concise.

**Priya:** Our research agent on Claude Fable 5.1 has the opposite trouble. It calls tools for a long stretch and tells the user almost nothing.

**Tomas:** Claude Fable 5.1 tends to write few progress updates, the short notes to the user about work in progress, during long tool-calling turns. Does the prompt discourage them?

**Priya:** It says, "Do not comment between tool calls."

**Tomas:** Delete that first. After it's gone, add an explicit request for updates. Both steps are part of the fix.

**Priya:** The same prompt has a long block that forbids most lists and discourages bold text.

**Tomas:** A strict Markdown-minimizing block suits Claude Fable 5.1 poorly, because the model already formats sparingly. A block that strict can suppress structure the content needs. Remove it or use a shorter formatting rule.

**Priya:** We plan to try Claude Fable 5.2 for that agent. Will the same wording cover it?

**Tomas:** Communication defaults vary by model, so check each one. For Claude Fable 5.2, ask for an opening line and for regular updates.